**How to evolve a multi-agent design over time**

These steps follow the advice in Anthropic's post on multi-agent coordination patterns, dated April 10, 2026, which covers generator-verifier, orchestrator-subagent, agent teams, message bus and shared state.

**Step 1: Start with orchestrator-subagent.** In this pattern a coordinator dispatches bounded subtasks to subagents. Anthropic recommends it as the starting point for most use cases because it "handles the widest range of problems with the least coordination overhead."

**Step 2: Observe where it struggles.** Move to another pattern only as specific needs become clear.

**Step 3: Keep checking the fit after a move.** A team may have adopted a message bus, a shared layer where agents publish and subscribe to events. Look at why its agents publish. If the events exist to share findings rather than to trigger actions, the post says the better fit is shared state, a persistent store that all agents read and write directly.

**Step 4: Consider combining patterns.** The post calls the five patterns "building blocks, not mutually exclusive choices" and says production systems often use more than one. It describes two hybrids:

- Orchestrator-subagent runs the overall workflow, and shared state serves a subtask that is heavy on collaboration. The post calls this a common hybrid.
- A message bus routes the events, and agent team-style workers handle each event type. Agent teams are the pattern for independent workers that build up context over long-running work.

In both hybrids, one pattern governs the overall flow of work while a second pattern governs how a particular part of it gets done.